**I planned to catch malformed authorization requests in my redirect handler and log them there. Will Claude's sign-in send those errors to my callback?**

It won't. In signing in with Claude (beta), a standard authorization request with a missing or invalid parameter ends on an error page, with no redirect back to your app. Your callback never runs for that attempt, so a handler there has nothing to log.

The remedy is on your side: fix the request in the code that builds the URL for `https://auth.claude.com/oauth/authorize`. Check the values against the discovery document, which lists `code` as the supported response type and `S256` as the supported code challenge method. If the parameters are all correct, look at the scopes, because asking for a scope that isn't allowed for your app produces an error page with no redirect as well.